`PREFLIGHT.md` is the readiness report of the code-modernization plugin's modernize-preflight command, written to `analysis/$system/PREFLIGHT.md`, where `$system` is the system's name. It opens with the Answers section (the person's replies to five questions) and the Check 6 scope finding. A table follows, one row per check with ✅ / ⚠️ / ❌, findings and fixes, then a Ready / Ready-with-gaps / Not ready verdict per command. The table is also printed in the session, ending with the single most important fix if anything is red and the next step:

```
/code-modernization:modernize-assess $system
```